**Header on the first call only**

An escape-room company generates puzzle stories with claude-fable-5-1. Its main client sends a beta header so that refusals include a token, while a small recovery script resends refused prompts to another model with no such header.

The script needs one too. Fallback credit (beta) expects a fallback beta on the request that might be refused and another on the retry. The two values can differ, and four qualify:

| Beta | Token fields on refusal | Object form and outcome |
| --- | --- | --- |
| `fallback-credit-2026-07-01` | Yes | Yes |
| `fallback-credit-2026-06-01` | Yes | No |
| `server-side-fallback-2026-07-01` | Yes | No |
| `server-side-fallback-2026-06-01` | Yes | No |

The outcome is the `usage.fallback_credit` object. Since the company wants to log what happened to each token, `fallback-credit-2026-07-01` is the value to pick; it is also the only one that provides the object form.